A vendor deal can create AI policy drift in two ways that get flagged: the new vendor's data use terms are ones the policy should mention, or an approved deviation departs from a standard position the policy implies the company holds. To spot these, Claude takes three things from each signed or approved vendor AI review: which vendor was added, which data use terms were agreed, and which accepted AI-specific provisions differ from the standard positions recorded in the plugin's CLAUDE.md. The instruction comes from the sweep mode of policy-monitor in the ai-governance-legal plugin (anthropics/claude-for-legal).